**Letting Claude use an internal site unattended in a project thread**

For up to 24 hours, or until the app quits, Claude can work on a private-network site in one project thread without asking, including while the user is away. Two questions remain: one before Claude runs a script it wrote on the site, and those on pages that embed another site.

This needs Claude Desktop on third-party (3P) 20.12914.0 or later, a project with a project chat, and `mcpPersistentAlwaysAllowEnabled` not set to `false`. The built-in browser address must be private IPv4, single-label, or end in `.home.arpa`, `.intranet`, `.lan`, or `.local`. The user grants it with **Allow for this session**.